Combining internal and public sources is a prompting technique for account briefs in Claude Cowork. The prompt names an internal system such as Salesforce together with public material such as the company's 10-K (its annual filing) and LinkedIn. The resulting brief opens with where the seller left off with the account and then layers the public signals on top.